video-analyst is a YouTube analyst for Windsor.ai, included in the Windsor.ai for YouTube & Video plugin in the Claude marketplace. It is meant for multi-step work on the user's YouTube channels. Examples include diagnosing a drop in views or watch time and finding which topics, formats and traffic sources drive growth.